**Q: My MCPB server needs the user to choose a folder at install time. I figure a dedicated folder type beats having them type a path into a text box. Am I on the right track?**

You are. MCPB bundles a local stdio MCP server, and its manifest collects install-time settings in `user_config`. Two of the setting types, `directory` and `file`, render native OS pickers. The manifest reference in the `build-mcpb` skill, part of the `mcp-server-dev` plugin, recommends them over free-text paths for better UX and validation.

```json
"rootDir": {
  "type": "directory",
  "title": "Root directory",
  "description": "Directory to expose to the server.",
  "default": "${HOME}/Documents"
}
```

Choose `"file"` as the type when the user should pick a single file.